A virtual escape-room host on Claude Mythos 5.1 shows the model a "minutes remaining" note each turn. When building a request, the code fills every past note from the live clock, so a note that once read "40 minutes" now reads "12 minutes". Long games lose their earlier reasoning.

Preserved thinking in the Claude API explains this. A `thinking` block's `signature` records every message before it, and the API recomputes that record from what is sent. A reminder already sent is part of it. Rebuilding the reminder from current state, rewording it or deleting it is an edit like any other change to an earlier turn: reasoning after it is lost (`drop_block`) or the request fails (`error`).

The host should store each note as first sent, replay it unchanged, and deliver the new time as a newly appended reminder.